Whether an installed Claude API SDK is under MIT or Apache terms depends on where its version falls relative to the first release for API version `2026-10-21`. Below that release, the MIT License still applies. For example, a Python `anthropic` package older than 2.0.0 is MIT-licensed, as is a C# `Anthropic` package older than 13.0.0, a TypeScript `@anthropic-ai/sdk` older than 1.0.0, or an `ant` CLI older than 2.0.0. From those versions onward, the license is the Apache License, Version 2.0.